A drone-mapping firm's rollout plan has five steps, all assigned to one engineer, and step three says "installer registers our signing authority". The goal is to let Claude look up flight records in an internal service, using certificates that the firm makes itself.

Step three needs a different name beside it. For an MCP tunnel in Claude Enterprise with your own certificates, the certificate authority (CA) that you create is added in claude.ai by a person who holds the Owner or Primary Owner role. The setup component of the tunnel stack (the deployed software) creates and adds a CA only under the setup token option.

The engineer should therefore create the CA and hand it to an Owner or Primary Owner to add. Because a person adds the CA, the stack needs a connect token but neither a setup token nor access to `api.anthropic.com`.